Whether a keyless object type fails loudly or quietly in Claude structured outputs depends on the SDK language. Java and Ruby developers see an error raised by the SDK. Python and TypeScript developers see none, because those SDKs transmit the field as an object with empty `properties`, and Claude can fill it only with `{}`. The types behind this are maps, dictionaries, and records, such as a Python `dict` or a TypeScript `z.record()`, none of which list their keys. A developer who knows the keys should switch to `z.object()` or to a nested Pydantic model.